`anthropic.claude-opus-4-7` is the model ID for Claude Opus 4.7 on Amazon Bedrock. A second ID, `global.anthropic.claude-opus-4-7`, applies on Amazon Bedrock (bedrock-runtime). Each one adds a prefix to the plain ID `claude-opus-4-7` that the Claude API uses.

```text
Amazon Bedrock:                    anthropic.claude-opus-4-7
Amazon Bedrock (bedrock-runtime):  global.anthropic.claude-opus-4-7
```

The bedrock-runtime form is the longer of the two, because it places `global.` in front of the `anthropic.` prefix.